A software company sells online retailers two tools built on Claude Platform: a coding assistant for storefront changes, and a checkout fraud check that shows "approved" or "declined." It plans to offer both with Enterprise Frontier Safeguards (EFS) and keeps one spreadsheet of who may use them.

One list falls short, because each offering is classified separately and each classification has its own EFS requirements. The classification determines which end customers (the company's own customers) an offering can serve and how many user profiles the company needs.

The coding assistant is promptable, with open-ended instructions and output, so every end customer must be eligible for EFS when first served with it. The fraud check enforces limits on both and is non-promptable. With EFS on Claude Platform, it can serve all its end customers; only those who store their own safety data and review their own Safety Cases must be eligible.